Lucía built a function that packages a chemistry lab's protocol notes as JSON so an agent can keep them. The lab is switching its Claude access to Google Cloud, and she has budgeted an afternoon for reshaping the payload.

The payload can stay as it is. Create a Memory, the Claude API endpoint that adds a text document to a memory store, takes the same two body fields on Google Cloud (Anthropic managed) as on the direct API:

```json
{"content": "content", "path": "/P"}
```

`content` is the memory's UTF-8 text, up to 100 kB (102,400 bytes), and `""` creates an empty memory. `path` is where the memory lives in the store; it starts with `/`, is case-sensitive, and looks like `/projects/foo/notes.md`. Lucía's changes go into the URL and the `Authorization` header, and the request still carries `anthropic-beta: agent-memory-2026-07-22`.